**Most of our developers work in Claude Code instead of calling the API directly. If an Anthropic reviewer reads one of those sessions, does Access Transparency catch it?**

Claude Code sessions are in scope. Access Transparency covers prompt and response content sent through Claude Code sessions or the Claude Messages API, and a manual view of that content by an Anthropic reviewer generates an event. Two lists narrow the coverage. The API or feature must be one that zero data retention (ZDR) covers, meaning it is marked ZDR eligible in the feature eligibility table of Anthropic's data retention guide. The product or platform must be listed as covered in the Access Transparency Surface eligibility table. The feature's exclusions apply too, including Claude consumer plans, partner-operated platforms and workspaces where Access Transparency isn't on.